Synchronous webhook processing is listed as deprecated in the Team Chat samples reference of the Zoom plugin for Claude, because it may time out. The term means awaiting a long-running process before sending the response. The recommended form sends the 200 first and then starts the work with an error handler attached.

```javascript
// Synchronous webhook processing (may timeout)
app.post('/webhook', async (req, res) => {
  await longRunningProcess();
  res.status(200).json({ success: true });
});
```

```javascript
// Async processing
app.post('/webhook', (req, res) => {
  res.status(200).json({ success: true });
  longRunningProcess().catch(console.error);
});
```